**Where's the switch for Claude's memory?**

Go to Settings > Memory. Anthropic's August 25, 2026 announcement points users there both to turn memory on and to control what Claude remembers. In those Memory settings, the Topics list holds the short files that make up Claude's memory, and each one can be read, edited, or deleted. The same settings let you opt in to having Claude remember sensitive subjects such as health or beliefs, which it does not store by default.